Notion and Google make up the Knowledge and docs category of Claude Tag's connection guides. The Google guide, Connect Google, covers Drive, Calendar and Gmail, and Notion has a separate guide called Connect Notion. Each one shows an admin how to create the credential under a dedicated account for Claude, what to paste into the connect form, and what to set as the **Allowed websites** value, meaning the URL to allow.